`PermissionMode` is the type in the Python Agent SDK (package `claude-agent-sdk`) that names the permission modes controlling tool execution. It is a `Literal` of six strings, so a mode is written as plain text with exactly this spelling and capitalization:

```python
PermissionMode = Literal[
    "default",
    "acceptEdits",
    "plan",
    "dontAsk",
    "bypassPermissions",
    "auto",
]
```

Three of the values use camelCase (`"acceptEdits"`, `"dontAsk"` and `"bypassPermissions"`), and the other three are single lowercase words. A subagent defined with the `AgentDefinition` dataclass takes one of these strings in its optional `permissionMode` field.